**`managedSettings` in the Agent SDK**

The Agent SDK's `managedSettings` option carries what Claude Code calls parent settings: settings supplied by the host application that launches Claude Code. On a machine where an administrator deploys managed settings, Claude Code can ignore them unless the administrator lets an embedding host add policy. The hook and skill keys `disableAllHooks`, `allowedHttpHookUrls`, `httpHookAllowedEnvVars` and `disableSkillShellExecution` need Claude Code v2.1.309 or later, or TypeScript Agent SDK v0.3.309 or later, when passed this way. An example value for the option:

```json
{
  "disableAllHooks": true,
  "disableSkillShellExecution": true
}
```